**A policy only works if your code obeys it**

Enforcement for custom tools in Claude Managed Agents (beta) depends on the application, because the application is what executes them. Code that ignores a call's `evaluated_permission` can run a denied call or one still pending approval. Outdated tool runners and environment workers can also run denied calls. So check each outcome before executing, and move to the latest SDK version. With both done, set the policy through the `permission_policy` field in the custom tool definition.